Whenever a contractor leaves the studio that makes a trivia game, Joaquín spends a morning generating a fresh Claude secret and pasting it into laptops and build settings. He wants that chore gone before the iPhone version ships.

Three Claude API authentication methods involve no key at all. CLI sign-in, Workload Identity Federation and App Attest each supply a short-lived access token for one workspace, so there is nothing to create, copy or rotate.

Developers run `ant auth login` on their own computers. The build pipeline moves to Workload Identity Federation, which an organization admin sets up in the Claude Console and which needs an identity provider such as GitHub Actions. The iPhone app uses App Attest. A Developer API key is still the fit for a server with no identity provider or a tool that asks for a key.